**Q: Should `read_page` in Claude's browser toolset include elements below the fold, or just what's on screen?**

That depends on `filter`. The `read_page` member of `browser_toolset_20260801`, the browser use tool on the Claude API, returns the page's accessibility tree as text, tagging each element with a reference like `[ref_2]`. Three settings are possible:

- With no `filter`, the result lists every visible element.
- With `"interactive"`, it lists only the visible interactive elements.
- With `"all"`, it also includes elements outside the viewport.

Off-screen content thus belongs in the result only for `"all"`. Your application produces this text from its own browser; build it from what the page renders, not raw DOM source, so hidden text, which could carry a prompt injection, doesn't reach Claude.